The "request ends with thinking" error on the Claude API is a 400 `invalid_request_error`:

```text
messages.{i}: The final block in an assistant message cannot be `thinking`.
```

It appears when the last message in the request is an assistant message and its last block is thinking. A response that was cut off is a common origin. There are two fixes: add a `user` message after it, or remove the cut-off message and resend with a higher `max_tokens`.